**Sorting prompt cleanup by what it fixes**

*Experienced with the Claude API, short on time. Which leftovers from older models hit cost, and which hit correctness?*

Stale prompt text falls into two groups on a newer Claude model. Instructions that the model follows too literally, such as "verify twice," cost money. Text that no longer fits the model costs accuracy.

For the second group, Anthropic's support-desk evaluation tested three patterns on Claude Opus 5: a retired thinking setting, contradictory rules, and a hand-rolled scratchpad (a reasoning area scripted in the prompt) that conflicts with the model's own thinking. Removing each one restored accuracy. If wrong answers are the complaint, look for those three first; if the bill is, look for over-obeyed instructions.